Installing the Eksplane AWS/EKS platform from a fresh checkout takes in several areas: the account prerequisites, the cluster's configuration, the network, a bastion and the private cluster. Someone who wants help with that installation can use the Eksplane plugin in the Claude marketplace, where the skill for it is called `setup`.